Two, 7 and 30 are the day counts that govern when a flagged machine is released in Anthropic's Claude for Manufacturing plugin. Good output reported at least two days later clears it. For a machine without output rows the wait is 7 days, extended to 30 while some other record shows it down, and neither limit applies if the stop or order remains open. No diagnosis record can clear a machine, and "seized" on an open stop or open repair order in the newest export holds it in place. These are the exit rules of the morning-plant-pulse lockout list.